Needing longer to reply is something a customer with their own bucket raises with the company whose Claude Platform workspace carries their traffic. Timing matters: the customer has to speak up before the window for responding closes. The company still can't write the reply for them, because the response file is the customer's to send. The window is the 7-day response period that comes with a Safety Case in Enterprise Frontier Safeguards.